Learners who would rather read a Claude Academy lesson video than watch it should look directly under the player, where a transcript appears if that video has one. Some videos do and others don't. Those who want to keep watching at a different pace can adjust it inside the player: the playback speed choices are in the gear menu.